**Decision guide: does the Customer.io plugin for Claude fit your situation?**

These questions compare common starting points with what the Claude marketplace listing for the Customer.io plugin says it offers.

*Do you want to use Customer.io from Claude through an official route?* The plugin connects the two by means of the official Customer.io MCP (Model Context Protocol) connector. You can find its entry at claude.com/marketplace/plugins/customer-io.

*Are you starting without a Customer.io account?* An existing account is not a precondition for beginning. The listing addresses newcomers directly: "New to Customer.io? Create your account while you connect." Signing up can happen during the step that links Claude to Customer.io.

*Is your task to bring Customer.io into an app you are building?* That case is covered. Adding the Customer.io SDKs, meaning its software development kits, to your apps is one of the listed capabilities.

*Does Customer.io need to be integrated with a system you already run?* The listing says the plugin helps set up integrations with your data warehouse, your CRM (customer relationship management system) and other tools. It names those categories rather than particular vendors, so it does not by itself confirm support for any specific product.

A developer new to Customer.io could therefore, going by the listing, create an account while connecting and then turn to the SDK and integration work.